Q: Confused about what goes on the tool versus what goes on the request in programmatic tool calling. Java, Claude API. Can someone separate them?

A: There is one setting for each. On the tool definition, name code execution as an allowed caller:

```java
.addAllowedCaller(Tool.AllowedCaller.CODE_EXECUTION_20260120)
```

On the next request, pass along the container id taken from the response you received:

```java
.container(response.container().get().id())
```

Programmatic tool calling means that your tool is called from code execution. In the Anthropic Java SDK it uses `CodeExecutionTool20260120`, `Tool` and `ContentBlockParam`, and the `20260120` date is the same in the class and in the allowed-caller constant. The feature is non-beta, so both requests go through `client.messages()`.